Dmitri runs workshops for a small design team and keeps the session boards in his Padlet account. He already plans the workshops by talking with Claude, and he would like to handle the boards in the same conversation without switching windows.

The Padlet connector covers this. It appears in the Claude marketplace under the tagline "Create and manage padlets", with an "Add to Claude" button. Padlets are the collaborative boards on Padlet, a visual board platform for collecting, organizing, and sharing content.

The link to Dmitri's boards is made through OAuth, an authorization protocol, and it attaches his own Padlet account. Once that link exists, he can work with his padlets directly in conversation with Claude.